`output_config.format` and `strict: true` are the two structured outputs settings, for JSON outputs and strict tool use. In an organization with customer-managed encryption keys (CMEK), Claude Opus 5.5 supports structured outputs, while Claude Fable 5.2 and Claude Mythos 5.2 don't. When such an organization moves requests from `claude-opus-5-5` to `claude-fable-5-2`, both settings have to be removed, and the application's own code takes over validating the output.